A graduate student, Daniel, sent thousands of survey answers to Claude in one group and is writing a script that checks whether the work has finished. He worries that asking again and again might disturb the job.

The group is a Message Batch, which is a batch of Message creation requests on the Claude API. The endpoint he needs is Retrieve a Message Batch:

```
GET /v1/messages/batches/{message_batch_id}
```

This endpoint is idempotent, meaning that repeating the call has the same effect as making it once, and it can be used to poll for Message Batch completion. Daniel's script can call it in a loop. Getting the output takes one more step. The response contains a field named `results_url`, and he accesses the results of the batch by making a request to that address.